**We run services in Go, Ruby and PHP. Which of them can use the Claude tool runner?**

All three can. The tool runner is the beta SDK feature that runs your tools when Claude calls them and handles the request/response cycle for you, and it ships in seven Anthropic SDKs: Python, TypeScript, C#, Go, Java, PHP and Ruby.

The way you define a tool is specific to each SDK. Python uses the `@beta_tool` decorator, TypeScript uses `betaZodTool()` or `betaTool()`, and C# uses `BetaRunnableTool`. Whether a tool returns a string or content blocks (text, image or document blocks) also depends on the SDK's tool signature, so check the helpers of each language you work in.